**Owning the agent loop while still using a browser driver**

*I want to log every message and decide myself when to call the API again. Does using the SDK's browser toolset lock me into its automatic loop?*

It doesn't. The tool runner, which can drive the agentic loop for you, is optional with the beta browser toolset in the Anthropic Python and TypeScript SDKs. Your own loop needs two things from the driver, the object that operates the browser:

- **Declare it.** Python takes the driver as is, `tools=[browser]`. TypeScript takes `tools: [browser.toJSON()]`.
- **Answer with it.** Hand each member call, such as `navigate`, to `browser.tool_result(call)` in Python or `browser.toolResult(call)` in TypeScript.

One duty comes with the manual route: the browser use tool requires stopping at a turn's first failed call and answering the rest without running them.